When an iPhone or iPad user finds that a widget has no Lock Screen version, or has no control, the fix is a request: the user asks Claude to add the missing piece. This applies to the personal widgets that Claude makes in the Claude app. The Claude changelog gave this instruction in its December 21 update to "Ask Claude for a Home Screen widget," the entry dated December 14, 2026.